Two requests land on the same morning at a car-rental company whose damage-report writer uses the Claude API. An analyst wants to pull spend data into a dashboard and needs exact parameters and response fields. A new hire wants working code that walks through cutting costs from start to finish.

Each has a published Anthropic resource. For usage and cost reports on Claude Platform, the analyst starts at the Usage and Cost Analytics API docs; the API reference pages linked from there carry the full parameter and response schemas. The new hire gets the cookbook "Cost optimization on the Claude API", a runnable end-to-end worked example:

```
https://platform.claude.com/cookbook/cost-optimization-cost-optimization
```

Neither replaces the two pages required before sizing any saving: the guide "Optimizing for cost and intelligence" and the Pricing page.